When a proposed action, product feature or business initiative needs to be examined for compliance, an in-house legal team may want to see which regulations apply, which approvals are required and where the risk areas lie. The Legal plugin in the Claude marketplace surfaces those three things, subject to review by licensed attorneys, through the skill named `compliance-check`.